**Extensions covered by the MCP Extension Support Matrix**

The Extension Support Matrix for the Model Context Protocol (MCP) tracks client support for six official extensions:

- MCP Apps
- OAuth Client Credentials
- Enterprise-Managed Authorization
- Skills over MCP
- Tasks
- Events

Each extension has its own column in the community-maintained matrix. All six are opt-in, which means that a client uses one only when both client and server declare support for it in their capabilities.